# Troubleshooting: a managed connector in Claude Desktop is missing or asks for sign-in

These entries cover servers deployed through `managedMcpServers`, the Claude Desktop managed configuration key for MCP servers, after changes in v4.29.0 (2026-10-27).

**Symptom: sign-in fails with AADSTS9010010.**
Microsoft Entra ID returns this error when it rejects the OAuth `resource` parameter. Version 4.29.0 added `omitResource` to the `oauth` member of remote entries for identity providers that do this. Set it to `true`.

**Symptom: the server disappeared after `omitResource` was set.**
The option has three prerequisites, and the server is not loaded when one is unmet. Check that the entry has its client ID, a scope that names the API, and exactly one sign-in server. The sign-in server is a tenant ID, or one authorization server, or an authorization URL together with a token URL.

**Symptom: the server vanished on Macs after an edit meant for Windows.**
Look at `platformOverrides`, which v4.29.0 added to local, remote and web search entries to give them another command, arguments, environment or helper on Windows, macOS or Linux. An error under any operating system drops the server on every device, so review all of the overrides. Settings that are merely left out fall back to the entry's own. A device on an earlier release uses the entry's own settings whatever its operating system.

**Symptom: Microsoft 365 users must sign in again.**
For an entry with `server: "microsoft365"`, v4.29.0 began keeping each user's saved sign-in per `tenantId`, `clientId`, `azureCloud` and `continuousAccessEvaluation`. Users who had already connected had to sign in once more after that update. If the request appears later, check whether one of those four values changed, because a change to any of them starts users from a fresh sign-in.